# Annotated code: Y.js shared state in Zoom Apps Collaborate mode

For text, whiteboards and other collaborative editing in a Zoom App, the Collaborate mode guide in the Zoom plugin for Claude recommends a CRDT pattern using Y.js. The reason it gives is conflict-free resolution. Its example reads as follows.

```javascript
import * as Y from 'yjs';
import { WebrtcProvider } from 'y-webrtc';

const meetingUUID = await zoomSdk.getMeetingUUID();

const ydoc = new Y.Doc();
const provider = new WebrtcProvider(meetingUUID.meetingUUID, ydoc, {
  signaling: ['wss://your-signaling-server.com']
});

const sharedMap = ydoc.getMap('app-state');

sharedMap.set('counter', (sharedMap.get('counter') || 0) + 1);

sharedMap.observe((event) => {
  event.keysChanged.forEach((key) => {
    console.log(`${key} changed to:`, sharedMap.get(key));
  });
});
```

**The packages.** `yjs` supplies `Y.Doc`, and `y-webrtc` supplies `WebrtcProvider`.

**The room name.** The provider's first argument is the meeting UUID from the Zoom Apps SDK call `getMeetingUUID()`. Every participant receives the same value, and each meeting instance has its own. The guide notes that this ID works equally as a Socket.io room or a Redis key.

**The signaling server.** The `signaling` option holds a server URL. Zoom's texteditor sample (github.com/zoom/zoomapps-texteditor-vuejs) uses public Y.js signaling servers, and the guide tells developers to host their own for production.

**The shared map.** App state lives in the map returned by `ydoc.getMap('app-state')`. A call to `sharedMap.set()` with a key and a value syncs to all peers automatically, so the example contains no separate send step.

**The observer.** `sharedMap.observe()` registers a callback, and `event.keysChanged` tells that callback which keys changed. Here it logs each changed key with its current value.